A fresh clone of a repo with a Claude app eval, committed the recommended way from `/claude-api build-eval`, has neither the report nor the script that builds it. Recovering the report takes two moves. First, run any `/claude-api` command, which makes the claude-api skill extract its guides and the lite builder. Second, point `node` at the builder, under the base directory shown when the skill loaded:

```bash
node "<base directory>/shared/evals/report/build-report-lite.mjs" .claude/hillclimb/<flow>/
```

The result is `report.html`, produced by `build-report-lite.mjs`.